**Q: I'm building a dashboard on the Claude Agent SDK for TypeScript and want to follow subagent work from start to finish. Which events should I listen for?**

Three events cover it:

- `task_started` is a system message in the SDK stream, emitted when subagent tasks are registered. Version 0.2.45 added it.
- `task_progress` events report background agent progress in real time, with cumulative usage metrics, tool counts and duration. Version 0.2.51 added them.
- `task_notification` events gained a `tool_use_id` field in version 0.2.47, which correlates a task's completion with the tool call that originated it.

The usage metrics in `task_progress` are cumulative, so treat them as running totals. Version 0.2.51 or later of the SDK provides all three additions.